**Q: What's a "promotion policy" in an AI code modernization, and why have one?**

It is a tiered review path, written down and agreed in advance, that sets the depth of human review for a change. Setting it is Step 3 of the six steps in Anthropic's guide "How to prepare for AI-driven code modernization projects" (September 2026). The reason for it is throughput: the guide says agents will produce changes far faster than any human team can review them diff by diff, so a tiered path lets the modernization finish on an acceptable timeline. Anthropic advises working the policy out with the reviewers and fitting it into the organization's existing change-management process wherever possible.